Claude for Microsoft 365 and Claude for Google Workspace are two ways Anthropic presents for nonprofits to use Claude inside office applications. Claude for Microsoft 365 works in Excel, Word and PowerPoint, where a nonprofit can, for example, turn a program budget into a board deck. Claude for Google Workspace brings Claude into Docs, Sheets and Slides to build grant budgets, draft appeals and update board slides.